A seat tier in Claude for Government is the allowance package that an administrator assigns to a user. It provides two usage windows, and both run at the same time. The 5-hour window caps how much the user can consume in a short burst, and the 7-day window caps consumption across a whole week. Each window refills automatically on its own schedule, so no action is ever required from the user to get the allowance back.